A handoff routine that cleans reasoning out of the transcript before calling a different Claude model creates a break instead of preventing one. Preserved thinking on the Claude API records the previous thinking block in each block's `signature`, so removed blocks can be noticed later, and `predecessor_missing` is among the names reported for switch-triggered breaks. The rule for routers and fallback code is never to filter out `thinking` blocks when the model changes.